A fresh mark doesn't yet clear a customer's requests for a workspace that has Enterprise Frontier Safeguards (EFS) on. Take a customer first marked under only the zero data retention (ZDR) terms, whose mark the platform has since removed and made again. The platform then checks the customer's status and holds off on moving their requests into the EFS workspace until Anthropic approves the user profile.